**Q: Coming from hand-rolled orchestration: do I write my own "dispatch task" tool for a Claude Managed Agents coordinator?**

You don't. Once an agent has a roster declared in its `multiagent` field (beta), the coordinator's thread receives two delegation tools automatically. `list_agents` shows it the roster, and `send_to_agent` gives a member a task or sends it a message. The coordinator decides when to call them, so there's no orchestration code on your side.

Your work is in the wording. The coordinator picks whom to spawn from each roster entry's `name` and `description`, so say what each agent is good at. Its `system` prompt should state what to hand off and to whom. Threads persist, so the coordinator can send a follow-up to a subagent that it called earlier, and that subagent retains its prior turns.